If spend figures and the credit panel are missing from the Claude for Government Analytics page, the selected view may be the reason. Except on the Breakdown tab, the page separates usage by kind of seat tier and presents only one kind at once. Of its two views, the one named Anthropic-managed tiers has no spend or credit panel, and only the one named Self-managed tiers can display them.